When everyone on a team should have identical Claude Code hooks, such as one shared auto-formatter and one shared set of blocked operations, define them at the project level and check them into the repository. Teammates then receive those hooks automatically. The place for project-level hook configuration is `.claude/settings.json`, which sits in the project's `.claude` directory.